**Who on a team can set up Claude sign-up for a connector**

Outsourcing the hosting of an authorization endpoint and login page is compatible with sign-up with Claude from a connector (beta), provided the team keeps control of both. The team also needs a homepage whose domain it can prove is under its control. On the Anthropic side, the developer setting up the feature has to belong to a Claude Console organization and hold its Admin role.